# Support thread: checking a remote worker from a Windows PC

**Question.** I develop on Windows. Our Claude Managed Agents environment is `self_hosted` (beta, Claude API), and the environment worker, the process that runs the agent's tool calls, is on a Linux server. How do I check from my PC that the worker is connected? Or should I log in to the server and check from there?

**Answer.** Check from your PC. The queue stats call authenticates with your Claude API key, and that key must stay off the worker host, where the agent's tool calls could read it. The credentials divide like this:

- The Linux server has `ANTHROPIC_ENVIRONMENT_KEY` and `ANTHROPIC_ENVIRONMENT_ID`, and it runs the worker.
- Your PC has `ANTHROPIC_API_KEY`, and it creates sessions and reads queue stats using the `ant` CLI or an SDK.

To get the CLI on Windows, install it inside Windows Subsystem for Linux (WSL):

```bash
curl -fsSL https://platform.claude.com/install/ant.sh | sh
ant --version
```

With the Python SDK, set `environment_id` to the environment's ID and run this check:

```python
client = anthropic.Anthropic()

stats = client.beta.environments.work.stats(environment_id)
print(f"workers_polling={stats.workers_polling}")
```

When `workers_polling` is 1 or higher, a worker is connected.

**Follow-up.** Can I put the environment key in `ANTHROPIC_API_KEY` for this?

**Answer.** No. The environment key authenticates the worker to its queue, and the stats call takes the Claude API key.

**Follow-up.** I signed in with the CLI in my WSL terminal. Where do I launch the script?

**Answer.** Launch it inside WSL too, so that your code finds the sign-in you made there.